`ANTHROPIC_WEBHOOK_SIGNING_KEY` is the environment variable that holds the signing secret of a Claude Managed Agents (beta) webhook endpoint. The secret is 32 bytes, carries the `whsec_` prefix, and is generated when the endpoint is created. It is displayed a single time, so store it securely right away. The Python SDK client picks the variable up and uses it to verify deliveries:

```python
import anthropic

client = anthropic.Anthropic()  # reads ANTHROPIC_WEBHOOK_SIGNING_KEY from env
```